**When my Claude Code permission hook turns something down, can I tell Claude the reason? And can I halt it completely?**

Yes to both. The `decision` object that a `PermissionRequest` hook returns has two fields reserved for `behavior: "deny"`. Put your explanation in `message`, and Claude is told why the permission was refused. Set `interrupt` to `true`, and Claude is stopped.

```json
{
  "hookSpecificOutput": {
    "hookEventName": "PermissionRequest",
    "decision": {
      "behavior": "deny",
      "message": "Deleting node_modules is not allowed here.",
      "interrupt": true
    }
  }
}
```

Neither field belongs on an `"allow"` decision, which has its own pair of fields, `updatedInput` and `updatedPermissions`.